A sales-reporting tool in Java asks Claude to run code that writes a chart file. The reply says that the chart is done, yet the developer reads only the text and cannot find an identifier for the file.

In the Claude API Java SDK, the ids of files generated by code execution sit inside the tool result blocks, and reading them is non-beta (`client.messages()`). For each response content block, called `block` here, the path has three steps. First call `block.bashCodeExecutionToolResult()`, which leads to a result `r`. Then call `r.content().bashCodeExecutionResultBlock()`. Finally call `.content()` on that result block; each item has a `.fileId()` method.

The reporting tool should check `block.codeExecutionToolResult()` as well as the bash variant. With an id in hand, `client.files().download(fileId)` downloads the chart.